**Our Claude OAuth app is "Limited to your organization" and coworkers use it daily. If I open it up for connector sign-up, they keep their access, don't they?**

Don't count on that. Opening the app can block members who aren't test users from signing in, and the block can last until Anthropic approves the app.

The setting involved is **Who can link**, on the app's **Settings** tab in the Claude Console. What you do for connector sign-up depends on its value:

- **Limited to your organization:** open the app to other people to go ahead, with the risk described above.
- **Test users only:** add your test users.

Signing in with Claude is in beta, so this behavior can change.